The `members` table belongs to the canonical claims schema of the fraud-detection skill in Anthropic's anthropics/healthcare repository. It holds one row per person, and `bene_id` is its primary key. The columns `dob`, `dod`, `sex` and `zip` are taken straight from the payer's member master. Of these, `dod` (date of death) drives the after-death check of detector D3, one of the skill's deterministic detectors. The other fields serve as context for the adjudication and synthesis stages.